**Q: Once the sweep has listed all the sites, does the Migration Kit have Claude churn through the whole list, easy ones first?**

It does neither of those things. The gap inventory prompt in Anthropic's Claude Code Migration Kit tells Claude to work the list complex cases first. For each site, Claude is to trace how the value actually flows through the code and propose the target translation, citing the call sites that prove it: where the value is created, where it changes and where it escapes. There is also an early checkpoint. The prompt says, "Do the first 20 rows, then stop and show me before fanning out," so the human sees a sample before parallel agents take on the rest.